**Why is `browser.toolset_name` wrong in my TypeScript filter?**

*I copied a filter from Python code to find the browser's calls. In TypeScript should both sides be camelCase, or neither?*

Only the driver's side changes. In the beta browser toolset, the driver exposes its name as `browser.toolset_name` in the Anthropic Python SDK and `browser.toolsetName` in the TypeScript SDK. The field on the response block stays `toolset_name` in both languages.

```python
block.type == "tool_use" and block.toolset_name == browser.toolset_name
```

```typescript
block.type === "tool_use" && block.toolset_name === browser.toolsetName
```

A hand-written loop applies that test to each block in `response.content`. The blocks that pass are the calls belonging to that driver, and those are the ones to answer with `tool_result` (`toolResult` in TypeScript).